**So if I deny a connector that a bunch of colleagues asked for, does the Claude API send each of them a rejection email? I'd like to know before I run it.**

No email goes out. When you deny a Connector Request (the members' gathered requests for one directory connector) with `POST /v1/organizations/connector_requests/{directory_connector_id}/deny`, members are not emailed. They can still see what happened, because claude.ai shows them the outcome. If you want colleagues to get a message explaining the decision, you would send that yourself.

The Deny Connector Request endpoint is part of the Connectors API, in beta for Claude Enterprise organizations only and not offered to those with HIPAA readiness enabled. Requests need the header `anthropic-beta: ce-connectors-2026-09-16`.